Tomás, a platform engineer at a university research group, knows that the model behind his gateway's routing alias takes half a million tokens. He wants Claude Desktop sessions to use that room, but he is unsure what to write as the value.

`CLAUDE_CODE_MAX_CONTEXT_TOKENS` takes the size of the context window counted in tokens, so half a million tokens is written `500000`. Tomás puts that value in the `env` block of Claude Code managed settings on each device. It changes the window only for model IDs that a Claude Desktop session doesn't recognize and would otherwise assume 200K tokens for, and it does so for all of them, so the number should be the smallest window among those models. Since new managed settings can replace Claude Desktop's policy, including the sandbox, he follows the "Add a key to Claude Code managed settings" procedure.